Two DNS setups on Google Kubernetes Engine each require an extra line when you install the sandboxes chart of self-hosted Claude Managed Agents. Cloud DNS for GKE, the setup on Autopilot clusters, takes `cloudDns` and nothing further. NodeLocal DNSCache takes `nodeLocalCache` along with `kubeDnsUpstreamIP`, whose address is the output of `kubectl -n kube-system get svc kube-dns-upstream -o jsonpath='{.spec.clusterIP}'`. Either value is written as `gke.dns` in `cma-values.yaml`, next to `platform: gke`, as in `gke: {dns: cloudDns}`.